**Who does what: the organization owner and the API operator in Claude Tag**

Controlling where Claude answers in Slack takes two roles. An organization owner changes certain things in claude.ai. An operator holds an Enterprise Admin API key and calls the Claude Tag API, which is in beta and limited to Claude Enterprise organizations.

**Ask the owner for these**

- *The default.* **Enable Claude Tag in Slack** is the organization-wide default. It is on the Slack page of Claude Tag settings, https://claude.ai/admin-settings/claude-tag/channels/slack.
- *Read-only mode.* While this mode is on, people can't turn Claude on by hand. API requests aren't blocked, so the operator's scripts keep working. The mode also stops most manual changes between runs of a sync from version control.
- *A refused environment.* A restricted runner pool is an environment that only some members may use and that an owner chooses in claude.ai. When a sync gets `runner_pool_restricted`, the operator resends the remaining settings and reports the mismatch to the owner.

**Do these through the API**

- Turn Claude on in approved channels.
- Audit channels and workspaces, and clear stored values.

**How the roles combine to turn Claude off in unapproved channels**

The procedure runs once. It turns Claude off in channels that are in use, so the operator enables the approved channels before step 1.

| Step | Role | Action |
|---|---|---|
| 1 | Owner | Turn read-only mode off, if it is on |
| 2 | Owner | Turn off **Enable Claude Tag in Slack** |
| 3 | Owner | Turn read-only mode on |
| 4 | Operator | Audit every channel and workspace |

In step 4, each workspace and each unapproved channel that stores `enabled` as `true` has it set to `null`. C# and Go name the setting `Enabled`.